**Opsera DevSecOps plugin: which tools does it have, and what do they output?**

There are four core analysis tools in the Opsera DevSecOps plugin from the Claude plugin marketplace:

- Architecture analysis, run with `/architecture-analyze`
- Security scanning, run with `/security-scan`
- Compliance auditing, run with `/compliance-audit`
- SQL security, run with `/sql-security`

According to the plugin's listing, each of the four produces detailed findings that carry severity ratings and actionable remediation steps. A result is therefore meant to tell you what was found, how serious it is and what to do about it, whichever of the tools you ran.